A QA lead at a company that builds a newsroom research-and-coding agent needs a review checklist for its Claude Fable 5.1 rollout. Anthropic's prompting guidance names the behaviors worth checking on this model.

For writing, check whether prose runs long and dense, whether chat replies have less structure than the content needs, and whether summaries copy source wording without marking it as a quotation. For agent loops, look for a single tool call per turn, turns that end before the work is finished or ask permission for work already requested, and a lead agent sitting idle while subagents run. For code, watch for unrequested fixes, extra committed test files, and whole files rewritten for small changes. Also confirm that client-side compaction summaries (the app's own condensed history) keep constraints, decisions, and exact details, and that answers about charts and dense images don't miss detail.